**Stytch MCP Server: SDK configuration tools**

The Stytch MCP Server, which the Stytch plugin in the Claude marketplace provides for programmatic management of a Stytch Project by AI assistants, keeps Consumer and B2B SDK configuration in separate tools:

```
getConsumerSDKConfig
updateConsumerSDKConfig
getB2BSDKConfig
updateB2BSDKConfig
```

The first two read and update the Consumer SDK configuration. The last two perform the same operations on the B2B SDK configuration.